**We have a dozen Claude Code group configurations and I need one new restriction in all of them. Can I script that instead of clicking through the console?**

You can, with the Claude Code Managed Settings API, which is in beta. It lets a script copy a setting into every group configuration and into the catch-all, the configuration for members who match no group configuration. Group configurations are an Enterprise plan feature of server-managed settings. The API requires an Admin API key, and only your organization's Primary Owner can create that key, so an Owner has to ask the Primary Owner for it. Write the script so that each configuration gets its own request containing its full settings, the new restriction included, because the API replaces whatever is stored.